**Can I pick the token count at which Claude Code compacts the context, and can I write it as `200k`?**

The environment variable is `CLAUDE_CODE_AUTO_COMPACT_WINDOW`. It sets the auto-compact window, meaning how full the context gets before compaction, and it takes a token count of `100000` or more. Whether `200k` works depends on your version: suffixed values of that kind require Claude Code v2.1.304 or later. On an earlier release, write the number out in full.

```bash
# Plain token count
export CLAUDE_CODE_AUTO_COMPACT_WINDOW=200000

# Suffixed form, v2.1.304 or later
export CLAUDE_CODE_AUTO_COMPACT_WINDOW=200k
```

Set either line before launching `claude`.